**Shift handoff note: Kubernetes restore, backup loaded, swap still to do**

Status: we are restoring self-hosted Claude Managed Agents. The backup loaded cleanly into `<database>_restored`, the second database created for it. Clients and the workers we started ourselves are stopped. Your part is the swap.

First, switch off automated sync in Argo CD, which manages this deployment. If sync stays on, it can undo our changes and bring back whatever you scale down. Keep it off until everything is running again and the Argo CD source matches what we actually deployed.

Then capture the server's Deployment name. An empty echo means you should confirm that `kubectl` points to the right cluster.

```bash
server=$(kubectl -n cma-server get deployment -l anthropic.com/role=server -o jsonpath='{.items[*].metadata.name}')
echo "$server"
```

The swap goes in this order: dispatcher and sandbox pods, servers, database renames, `ANALYZE;`. Please don't rename anything early. With components still running, sessions created since the backup can lose their files before we copy them.

The dispatcher is the component that manages sandboxes. Repeat these three commands for each environment, putting that environment's namespace after `-n`:

```bash
kubectl -n cma scale deployment cma-dispatcher --replicas=0
kubectl -n cma wait --for=delete pod -l anthropic.com/role=dispatcher \
  --field-selector=status.phase=Running --timeout=2m
kubectl -n cma delete pod -l anthropic.com/role=sandbox
```

When every environment is done, take the servers down:

```bash
kubectl -n cma-server scale deployment/$server --replicas=0
kubectl -n cma-server wait --for=delete pod -l anthropic.com/role=server --timeout=90s
```

At that point both databases can be renamed with the database administrator login, and `ANALYZE;` finishes the swap.